A logistics company's agent audits shipments in bulk, and its workers need to query an in-house tracking database. The developer begins building one listener per worker, plus a routing table to send each reply back to the right one.

That machinery is unnecessary with dynamic workflows in Claude Managed Agents (beta). A workflow run does its work on threads, which are context-isolated event streams, yet the tool calls from those threads surface on the primary thread's stream, meaning the session-level stream the client already reads. This covers custom tools, tool confirmations, and sandbox tools on a self-hosted sandbox.

Each such event has a `session_thread_id` that identifies which of the run's threads made the call, which is handy for logs. The answer doesn't need it: reply with only the `tool_use_id` or `custom_tool_use_id`, and the routing table can go.